"It says it won't take on the whole thing," reports a tester of a point-of-sale rewrite agent. The job is a multihour coding task, and the developer had given Claude Opus 5.6 only 20,000 tokens for all of it.

The number was set as a task budget, the advisory token allowance for a full agentic loop (`output_config.task_budget`, beta on the Messages API with the `task-budgets-2026-03-13` header and a supported model). A budget that is clearly insufficient for the work can produce behavior that looks like a refusal. Claude Opus 5.6 might decline to attempt the task, scope it down aggressively, or stop early with a partial result, because the alternative is starting work that it cannot complete.

The API accepts 20,000 because it is the minimum `total`, but the value does not fit this job. The developer should raise it, sized from measured token spend on real tasks.